When a `SIGTERM` or `SIGINT` arrives at a Python process serving a self-hosted Claude Managed Agents sandbox, the worker may be partway through a work item and holding modified memory files. It stops that item and uploads those files before exiting if its task is cancelled, so cancellation should replace killing the process. With `task` created by `asyncio.create_task(worker.run())` on an `EnvironmentWorker`, the signals are routed to `task.cancel`:

```python
loop = asyncio.get_running_loop()
for signum in (signal.SIGINT, signal.SIGTERM):
    loop.add_signal_handler(signum, task.cancel)
with contextlib.suppress(asyncio.CancelledError):
    await task
```